**Typing the results of meeting calls**

Lucas is moving a sales team's React Native app from JavaScript to TypeScript. The app joins and starts Zoom meetings, changes their settings and tidies up afterward. He needs to know which calls hand something back and what type it has.

He finds the signatures in the Wrapper API Reference of the Zoom plugin, a partner-built Claude plugin in Anthropic's knowledge-work-plugins repository. For the Zoom Meeting SDK React Native wrapper it lists:

```ts
joinMeeting(config): Promise<number>
startMeeting(config): Promise<number>
updateMeetingSetting(config): void
cleanup(): void
```

`joinMeeting` and `startMeeting` each return a `Promise<number>`, so Lucas awaits them and stores the result as a number. `updateMeetingSetting` and `cleanup` return `void`, meaning that they give back no value, so he calls them without assigning a result.